**Writing plain-language alerts from Claude Tag events: a style guide**

Alerts built on the Activity Feed should use the words that admins know. This guide covers Claude Tag events, including those from the Claude Tag API, a beta offered only to Claude Enterprise organizations.

**Translate the nouns.** Write "channel" or "workspace" where an event name says agent, since an agent is a Slack channel or Slack workspace. Write "Bundle" where it says proxy profile, which means a Claude Tag Bundle. A proxy rule needs a closer look before wording: it is either a domain entry or the hosts and paths that get a Bundle credential, so "a rule changed" tells the reader too little.

**Describe rotations precisely.** `ccr_agent_proxy_credential_rotated` means that a credential's secret was replaced outside the API. A good alert shows both IDs in order:

> Secret replaced outside the API. Before: `previous_credential_id`. After: `credential_id`.

Printing both values lets a reader who noted the earlier `id` follow the credential to its current one.

**Hedge after a `503`.** When a request to change a Bundle returned `503`, the feed might not match what was stored, and the alert should say what to read.

| Request changed | What the feed can show | Alert should point to |
| --- | --- | --- |
| Repositories | An event with an empty list of repository changes | The Bundle's repository lists |
| Plugins | Possibly no event | The plugin list |
| Credentials | Events even if nothing was stored | The credential list |
| Domain entries | Events even if nothing was stored | The domain entries |

The plugin case may leave no event to trigger an alert, so the code that received the `503` has to raise that one itself.